**Spinner isn't enough. Any alternative to summaries on Claude Sonnet 5.6?**

*Users want to know what it's busy with. Summaries come too late.*

Ask for thinking titles. On Claude Sonnet 5.6 and Claude Opus 5.6, a thinking block's summary shows up only after that block's reasoning ends, so it can't describe work in progress. Change `display` from `"summarized"` to `"titles"` in your Claude API request. With that value, each `thinking_delta` event that has text carries one thinking title, which you can show as a sign of what Claude is working on. Titles take the place of summaries, so the request that asks for titles is no longer asking for summary text. Some `thinking_delta` events have no text, so skip those when you update the label.